**Zoom App: how do I know whether to display the sign-in button?**

Look for `'authorize'` among the supported APIs. The zoom-apps-sdk skill in the partner-built Zoom plugin for Claude (repository anthropics/knowledge-work-plugins) treats that entry as the sign that In-Client OAuth is available. Call `zoomSdk.getSupportedJsApis()`, which reports the Zoom Apps SDK APIs the app can use, and render the button only when the check passes:

```javascript
const { supportedApis } = await zoomSdk.getSupportedJsApis();

if (supportedApis.includes('authorize')) {
  // In-Client OAuth is available
  showAuthButton();
}
```

In this example from the skill's running-contexts guide, `showAuthButton()` is never called when `'authorize'` is missing from the list. The check is needed because API availability varies with the running context, meaning the surface of the Zoom client where the app is loaded.